A developer at a podcast hosting company saved the ID of the key entry that lets Claude reach the billing service from Slack. To inspect it, his script loops through every stored entry until the ID matches.

The Claude Tag API (beta, Claude Enterprise organizations only) can read one Claude Tag Bundle credential directly. A Bundle holds credentials for outside services, so the call needs two IDs. In the Python SDK, the credential's `apc_` ID is passed positionally and the Bundle's `capp_` ID is the `bundle_id` keyword:

```python
import anthropic

client = anthropic.Anthropic()

credential = client.beta.organization.claude_tag.bundles.credentials.retrieve(
    "apc_01SvpyRQK3nN6eH9uhRA7n1q",
    bundle_id="capp_011CZkZjLP1cWxj5EtMmdgbq",
)

print(credential.display_name)
```

The Enterprise Admin API key in `ANTHROPIC_API_KEY` needs the `read:claude_tag` scope. The response describes the credential and doesn't hold its secret.